Ubuntu and Debian users who want to run Claude Code outside a terminal or IDE can install a standalone app with apt, keeping in mind that it is in beta on those two systems. Mac users get a download that covers Intel and Apple Silicon, and Windows users pick between an x64 download and an ARM64 one. All of these install the Claude desktop app, which comes with Claude Code included.